Nadia analyzes sales data for a furniture retailer, and while reading through the files of a plugin she has just installed, she keeps meeting a strange phrase with two tildes in front of it. She wonders whether she has to replace it with the name of her company's database.

She is using the Data Analyst plugin from Anthropic's knowledge-work-plugins GitHub repository, and the tildes mark a placeholder. The plugin's files write `~~category` to stand for whatever tool the user has connected in that category. The phrase she found is this one:

```
~~data warehouse
```

It might mean Snowflake, BigQuery, or any other warehouse that has an MCP server, the kind of server through which a tool is connected. In Nadia's case it refers to whichever warehouse she connects.